**Q: With the sandbox on, Claude used to give up on network hosts that weren't in my allowed list. Now it tries them, and I get to approve the host. What changed in Claude Code?**

The prompt for the sandboxed Bash tool changed. Claude Code 2.1.243 (August 25, 2026) stopped listing the allowed network hosts in that prompt, which is the text that describes the tool to Claude. The purpose was to stop Claude from assuming that any unlisted host is blocked. Without the list, Claude attempts the request, and you can approve the new host. What the release removed was the host list in the tool prompt, and approving a new host is still up to you.